No new key was needed when browser-session transcripts joined the Compliance API on September 18, 2026. An existing Compliance Access Key with the `read:compliance_user_data` scope could read them from the local session endpoints. Availability was limited to a beta for Claude Enterprise organizations. The sessions in question come from Claude in Chrome, and their `product_surface` value is `claude_in_chrome`.